**Why is "so far" fine in a merged result when "still running" isn't? They look like the same kind of wording to me.**

The difference lies in which block the words come from. Both cases arise with Claude API async tools after you leave a response out of `messages` and a new result goes into the last `user` message.

If you join a call's first running result with its final result, the API accepts the single block. Text in it saying that the work is still running can then lead Claude to call the `wait` tool and not report the outcome. Send the final result alone instead.

A progress update is a late result, and the API tells Claude a late result's `status`. Words such as "so far" can therefore stay in the merged block.